**HIPAA enablement date and Claude Mobile apps**

December 2, 2026 determines how a HIPAA-ready Claude organization starts out on mobile. First-time HIPAA enablement on or after that date starts it at Block all mobile apps, and members' phones may hide the organization and afterward drop the saved copy. Enablement before that date starts it at No restriction, which a later application of the HIPAA configuration leaves alone. No restriction is also the ordinary default of the Mobile app restriction setting on Team and Enterprise plans.